**User namespaces inside the TypeScript Agent SDK sandbox**

Some tools need to create user namespaces while running as sandboxed commands. On Linux and WSL2, the TypeScript Agent SDK can permit that, provided Claude Code is v2.1.305 or later. The permission has a cost, because Bash sandboxing becomes looser once it is granted, and it is off by default. To grant it, edit the `SandboxSettings` object passed as `sandbox` to `query()` and change `allowNestedUserNamespaces` from its default of `false`:

```typescript
sandbox: {
  enabled: true,
  allowNestedUserNamespaces: true
}
```